Getting input from a user in a Claude Agent SDK application can take several forms. Interruptions, extra context and follow-up chat messages call for streaming input. Forms, external approval systems and domain-specific interactions call for custom tools. Those two are the additional routes, while most cases of approving a tool call or answering Claude's question are handled by the `canUseTool` callback and the `AskUserQuestion` tool.